**First project on our company's self-hosted Claude Managed Agents. Ops gave me a "server API key", but the server uses Amazon Bedrock. Do I have to ask for cloud credentials for my script as well?**

No, the key from ops is the one your script needs. Applications, meaning your own code and scripts that reach the server with the SDK or the `ant` CLI, hold the server API key, and it authenticates their requests to your company's server. The Bedrock side uses a separate secret called the inference credential, which authenticates the server's model calls to the inference provider. The server holds that credential and calls the provider whenever the agent needs the model. Applications don't need it, and neither do workers.